A local history archive is summarizing decades of transcribed newspaper articles with the Claude API. No one needs results right away, and every request repeats the same long style guide. The developer's cost spreadsheet has two columns, one saving for unhurried work and one for repeated text, because he assumes he must pick between them.

He can use both. The Batch API suits tasks that are not time-sensitive, and prompt caching reduces the cost of repeated context such as his style guide. The two discounts can be combined, and together they save significantly compared with standard API calls. His estimate should use the cache read price of the model he chooses, since that price differs by model.

One exception matters if he later moves to Claude Managed Agents: those sessions have no batch mode, so the Batch API discount does not apply there.